# Code review: data-quality assertions for a Claude Enterprise Analytics API pipeline

The change adds Python checks over counts that the pipeline has already stored in local variables:

```python
assert searches_today == searches_first_pull        # web_search_count
assert connector_users_first_pull is not None or connector_users_today is None
assert chat_messages_filtered <= chat_messages_unfiltered
assert set(project_rows_today) == set(project_rows_first_pull)
```

**Line 1.** This fails on valid data. A fix announced November 23, 2026 made the top-level `web_search_count` in List User Activity include searches from tools it had not counted, mostly from Chat and Cowork unified. Counts for November 17, 2026 (UTC) and later can be higher on a second pull.

**Line 2.** A `null` can become a number. In Get Connector Usage, `individual_auth_distinct_user_count` and `managed_auth_distinct_user_count` had dropped connector users in chats that the session counting change reached. The fix, live by November 23, 2026, added most of them back for most organizations, from November 19 (UTC).

**Line 3.** Please remove it. With the project fix scheduled for November 24, 2026, a user's chat `message_count` in List User Activity could be higher with the `project_id` filter than without it, because the unfiltered response counts some of those messages in `chat_cowork_unified_metrics.sessions.message_count`.

**Line 4.** The same fix was to count most project chat messages that Get Chat Project Usage had missed, such as those sent after a chat moves into a Cowork cloud session. From November 20, 2026 (UTC), more projects could appear, with higher `message_count`, `distinct_conversation_count`, and `distinct_user_count`.

**Suggestion.** Give each metric its own cutoff of November 17, 19, or 20. None of the three fixes recounted days before its cutoff, so the equality checks make more sense for those earlier days.